**Q: I've seen sample code grab a single `tool_use` block with `next(...)`. Can't Claude return several? What makes that reasonable?**

It can: a Claude Messages API response may carry more than one `tool_use` block (a request to run one of your tools). The `get_weather` sample pattern pairs its `next(...)` with a setting that asks for at most one tool call in each turn. That setting, `disable_parallel_tool_use`, is a field nested inside the `tool_choice` object. In the Anthropic Python SDK, with `tools` and `messages` already defined:

```python
response = client.messages.create(
    model="claude-opus-5-6",
    max_tokens=1024,
    tools=tools,
    tool_choice={"type": "auto", "disable_parallel_tool_use": True},
    messages=messages,
)
tool_use = next(block for block in response.content if block.type == "tool_use")
```

The sample passes the same `tool_choice` again on the follow-up request that returns the `tool_result`.